Logging `response.usage` gives a Claude API application that records no usage a way to measure its cost work. The change is classed as a free win, meaning that it costs no output quality, and it goes in as a diff of its own. From then on, each later cost lever (any change made to cut spend) can be measured from those logs, even when the usage and cost reports are not available.